**Turning Promptfoo JSON into a table of percentage scores**

Analyzing output from Promptfoo, the open source LLM evaluation toolkit, starts with one row per test. Those rows are nested at `data["results"]["results"]` in the loaded JSON. A `provider` or `prompt` value may be a dict, in which case its `label` is kept. Scores are multiplied by 100, and missing ones become `np.nan`. The Claude Cookbook's July 2024 Retrieval Augmented Generation (RAG) guide does this in Python with pandas and a helper named `extract_score`.

```python
import json
import numpy as np
import pandas as pd

with open("data/end_to_end_results.json") as f:
    data = json.load(f)
results = data["results"]["results"]
df = pd.DataFrame(results)

for col in ["provider", "prompt"]:
    df[col] = df[col].apply(lambda x: x["label"] if isinstance(x, dict) else x)

def extract_score(x):
    if isinstance(x, dict) and "score" in x:
        return x["score"] * 100  # Convert to percentage
    return np.nan

df["score"] = df["gradingResult"].apply(extract_score)
```